Priyanka has just started as a contract seller for a logistics firm, and nobody has given her access to link the company's systems to anything yet. What she does have is a spreadsheet of open deals and a transcript of yesterday's call.

Those files are enough for Anthropic's Sales plugin, published in the GitHub repository anthropics/knowledge-work-plugins. The plugin is built to work with the tools a team already uses: the CRM (the customer database), email, calendar, chat and call recorder. When nothing is connected, its skills work from uploaded files instead. The README names a pipeline export, a transcript and a list of accounts as examples. Priyanka can upload her spreadsheet as the pipeline export or give the transcript to a skill, and the skill works from that file.